**Q: I assumed that any member of a customer's Claude organization could click through the Linked billing approval. One of their engineers tried and couldn't link it. What's missing?**

Most likely a role. Membership alone isn't enough: in Linked billing, which is in beta as part of Claude Platform OAuth, the person who approves your app needs the Admin or Billing role in the Claude organization being linked.

The role has to be held in that specific organization. Being an Admin somewhere else doesn't let the engineer link this one. Ask the customer to have someone with the Admin or Billing role go through the approval page on `auth.claude.com`. It also helps to state this requirement in your onboarding instructions so that the right person starts the flow.